**Where is Anthropic's handling of received data explained?**

*New admin here. Claude Desktop on 3P sends some data back to Anthropic, and I'd like to read what Anthropic does with it. Which document covers that?*

Read Anthropic's Privacy Policy at https://www.anthropic.com/legal/privacy, which describes how Anthropic handles the data it receives. For Claude Desktop in third-party (3P) mode, data reaching Anthropic includes the operational telemetry sent by default, namely crash reports and product analytics with no prompt or response content. If your organization is managed from the Enterprise Admin Console and has turned on usage analytics, Anthropic also receives session, token and estimated-cost counts from users' apps.